A logistics company paused a misbehaving dispatch agent on Tuesday, and on Wednesday it has to roll the server's database back to Monday night's backup. The operations lead assumes the agent will stay frozen.

It won't. On a self-hosted Claude Managed Agents server, restoring the database undoes each pause, forced stop, archive, and delete that came after the backup. Tuesday's pause is missing from Monday's data, so the dispatch agent comes back unpaused.

The remedy is to control the order of startup. The team restores the backup, starts only the servers, repeats the lost pauses, forced stops, archives, and deletes, and keeps sandboxes from starting until that work is done. Whoever carries this out needs an administrator's credential and a terminal set up the same way as for pausing an agent.